**Q: We run two apps that embed srt on one Windows workstation. One needs localhost access and the other should stay locked down. Since the setting lives in each session's config, each app can choose its own value, can't it?**

They can't. In Anthropic Sandbox Runtime (srt) on Windows (alpha), the `network.allowLocalBinding` key is written per session, but the loopback mode that it names belongs to the machine. Every session on the machine, of every application that uses this install, must ask for the installed mode. A session that asks for the other mode does not start and gets the error code `wfp_loopback_mismatch`. Two applications that need different values therefore cannot share a machine.